Two research preview MCP tunnels in the same Claude Enterprise organization can need different handling after a credential leaks. An Owner tells them apart by opening each tunnel's page from **Organization settings > Tunnels** in claude.ai and reading what it shows: which banner appears, if any, and which kind of token is listed. That banner or token determines the response. The label to set aside when picking between the research preview procedures is the **Beta** badge.